Session history for a music school's overnight timetable agent ends with a question, "Should I move the cello lesson to room B?", followed by a pending tool approval. At 2 a.m. nobody answered, and other work on the school's self-hosted Claude Managed Agents server queued behind it.

A run of a scheduled deployment can stop to wait for a person, and a wait for approval can hold a worker for an hour. Two changes prevent it. First, give the agent tools that need no approval. Second, state in the run's first message that nobody is there to answer questions, for example:

```text
Build tomorrow's room timetable. Nobody is available to answer questions during this run.
```